**My docstrings and type hints are careful because the OpenAI Agents SDK builds the tool schema from them. The Claude Agent SDK's `@tool` picks them up the same way, right?**

That's where the two Python SDKs differ. The OpenAI Agents SDK's `@function_tool` derives the schema from type hints and the docstring. The Claude Agent SDK's `@tool` takes the name, the description and the schema as explicit arguments, so what you write there is what the model sees:

```python
from claude_agent_sdk import tool

@tool(
    "check_policy",
    "Look up the expense policy for a category. Returns the approval limit.",
    {"category": str, "amount": float},
)
async def check_policy_claude(args):
    ...
```

When you port a tool, move the docstring's text into the description argument and restate the typed parameters in the schema dict.